A university robotics lab keeps its agent's environment on a workstation attached to the test rig. A graduate student has started writing her own loop to pick up work for that machine, plus a script to report on it and halt it.

Claude Managed Agents (beta) has a resource for this case. Environment Work is meant for self-hosted environments, and the Python and TypeScript SDKs expose three client methods for it:

```python
client.beta.environments.work.poller(...)
client.beta.environments.work.stats(...)
client.beta.environments.work.stop(...)
```

Alongside them, `client.beta.environments.work.worker(...)` is a factory that returns the self-hosted worker class, `EnvironmentWorker`. The class is also importable from `anthropic.lib.environments` in Python, `@anthropic-ai/sdk/helpers/beta/environments` in TypeScript and `anthropic-sdk-go/v2/lib/environments` in Go. Managing the environment object itself uses the parent resource, `client.beta.environments`, with `create`, `retrieve`, `update`, `list`, `delete` and `archive`.